The `pdf/` example shows an Agent Skill directory that combines instructions, reference material and scripts:

- `SKILL.md`: main instructions, loaded when the Skill is triggered
- `FORMS.md`: form-filling guide, loaded as needed
- `reference.md`: API reference, loaded as needed
- `examples.md`: usage examples, loaded as needed
- `scripts/analyze_form.py`: utility script that Claude runs and does not load
- `scripts/fill_form.py`: form filling script
- `scripts/validate.py`: validation script